**Import configuration in Claude Desktop on 3P**

**Import configuration** is an option in the **Configure Third-Party Inference…** window of Claude Desktop on third-party (3P), the app in third-party inference mode. It loads a small configuration file that an administrator supplies and that contains only the bootstrap keys (`bootstrapUrl`, optionally `bootstrapOidc` or request headers). This fits an organization that runs a bootstrap server, an HTTPS endpoint it operates that returns each user's configuration at sign-in, but doesn't use MDM. After the user signs in, the bootstrap server supplies everything else.